**How do I ask the cookbook's observability agent a follow-up question? I need a minimal example.**

Make two calls to `send_query` and add one flag on the second. The Claude Cookbook's Observability Agent notebook (published September 12, 2025, written in Python) did it like this:

```python
from observability_agent.agent import send_query

result1 = await send_query("What's the current CI status for facebook/react?")

result2 = await send_query(
    "Are there any flaky tests in the recent failures? You can only make one tool call.",
    continue_conversation=True,
)
```

The opening call needs only the prompt, and the follow-up passes `continue_conversation=True`. Note the import path: `send_query` is the cookbook's own wrapper, which lives in the `observability_agent.agent` module and packages the notebook's GitHub-monitoring pattern for reuse.